The Tools tab of a connector is where an Owner on a Claude Team or Enterprise plan configures action restrictions, the org-wide limits on what the connected service can do. Permissions are categorized by type, for example read-only tools and write/delete tools. Each category or individual permission is set to Always allow, Always ask (previously Needs approval) or Blocked. If the tab shows no tools to set, the Owner connects the service to their own account first.